**No Managed Agents access here. Does that lock me out of the Anthropic Terraform provider?**

*I only want organization resources in code, and I figured the provider needed Managed Agents turned on.*

You can use it without that access. An organization with access to Claude Managed Agents is required only when your configuration contains Managed Agents resources, for example `anthropic_beta_agent` or `anthropic_beta_environment`. A configuration without them doesn't carry that requirement.

Two tools are needed in either case:

- Terraform, at version 1.11 or later.
- The `ant` CLI, whose `ant auth login` command signs you in at a terminal.

Should you add an agent or an environment to the configuration later, the access requirement starts to apply at that point. Keep in mind that the provider is in beta.